**Q: Two requests came in. One company uses our app for its own staff, and another buys Claude API access from us. Do both qualify to apply to Anthropic for ZDR?**

A: Only the first might. The end-customer application for zero data retention (ZDR) on Covered Models is for a company that meets all three conditions: it's an established company that Anthropic can verify from public records, it has a direct agreement with you, and it uses your product for its own internal business use. The company using your app internally is a candidate if the other two conditions also hold. The company buying API access from you is a `passthrough` user profile, and it can't get ZDR this way. Refer only end customers who need ZDR and are likely to qualify.